Running a shell command and editing a file are separate abilities in the Claude API's code execution sandbox, yet you don't define a tool for each. Adding `{"type": "code_execution_20250825", "name": "code_execution"}` to a request grants both automatically. When Claude needs to view a config file, create a script, or change a line of code, the sub-tool it calls is `text_editor_code_execution`. When it needs to execute something in the shell, it calls `bash_code_execution`.